**Answering Claude Code dialogs with single letters**

To confirm with `y` and decline with `n` in Claude Code, add a binding block to `~/.claude/keybindings.json`. Typing isn't affected, because a focused text field still receives `y` and `n` as letters. The trade-off is scope: the letters will accept or cancel even dialogs that don't list them as keys. The block uses the `Confirmation` context and the actions `confirm:yes` and `confirm:no`:

```json
{"bindings": [{"context": "Confirmation", "bindings": {"y": "confirm:yes", "n": "confirm:no"}}]}
```